The general accessibility guidance in the data-visualization skill of Anthropic's Data Analyst plugin asks for sufficient contrast between data elements and the background. It also warns against conveying information only through spatial position and says to add labels. Printing is a further consideration, which the skill puts as a question: "does the chart work in black and white?"